The Dropbox plugin for Claude is set up in a short sequence. A user first installs the plugin, then completes Dropbox OAuth (the authorization step for the Dropbox account) when prompted, and reviews the permissions being requested. After that, the user simply asks Claude for what they need in plain language, for instance "Find the Q4 planning deck in Dropbox."